Cheaper reasoning can mean weaker results on difficult work, so the trade deserves a test. A developer can send the application's real prompts to the Claude API at different settings and compare answer quality with the thinking tokens billed. The setting to vary is the effort level. As it goes down, Claude thinks less frequently and more briefly, which lowers spend on thinking but can reduce quality on hard tasks.